Whether devices need preparation before an Entra ID rollout of Claude Desktop on 3P with Microsoft Foundry depends on the sign-in flow. Nothing has to be prepared on the device when users sign in with a device code or through the browser. Preparation matters when sign-in goes through the native Microsoft identity broker of the operating system, because each machine has to satisfy that broker's platform requirements. That option is the broker flow, selected by setting `inferenceFoundryAuthFlow` to `broker`.